**`resource` and the server a token is issued for**

In Enterprise Managed Auth for Claude connectors (Team and Enterprise plans), `resource` can appear as a parameter on the token request and as a claim inside the identity assertion, the signed JWT. After the Resource check, the authorization server issues the access token only for the MCP server given in the parameter. If the request has no parameter, the token is issued for a server that the claim names. A request carrying neither the parameter nor the claim passes the check.